A continuous improvement engineer plans to look back at Tuesday's numbers later. Tuesday's morning run could not publish, yet it produced a full set of figures, and he asks whether that day is safely kept.

It is not, and the reply must not suggest otherwise. In the morning-plant-pulse skill of Anthropic's Claude for Manufacturing plugin, the compute engine `pulse_compute.py` writes each production day's record to `day_records.json`, but that does not make the record stored. Until a `set` has returned in the current run, a record is *computed, not stored*. The skill tells Claude never to write that a day "is stored" or "was saved" on a run that could not publish. The engineer can check the reply's one line about the day's record, which gives the key, `data_complete`, the gap, and whether it was stored or not.